Routine jobs such as triaging inboxes and checking statements go to AI agents, while the people on an investment firm's operations team work through the reconciliation breaks (unmatched records) that call for judgment. That split is the outcome Anthropic gives for middle-office operations in "The AI Investment Firm", its guide whose operations use cases cover reconciliation, shared-inbox triage, document checks and a pre-market brief.